An operations lead at a climbing-gym chain asked for alert emails labeled with the words "Gym Ops", so the developer wrote `Gym Ops <ops@example.com>` in the settings of the company's self-hosted Claude Managed Agents server. The server log answered with a message containing `must be one plain email address`.

The text in front of the address is a display name, and an email address in these settings can't have one. The accepted form is `local@domain` alone, which here means `ops@example.com`, with the label and the angle brackets removed. Because this is a mail error, the `check-mail` command shows it as well. The developer trims the value down to the bare address and restarts the server.